**I tried to filter Claude usage with `service_tiers[]=fast`. Isn't fast one of the service tiers?**

No, speed and service tier are separate dimensions in the Claude API's legacy Messages usage report (`GET /v1/organizations/usage_report/messages`). The `service_tiers[]` filter and the `service_tier` response field take six values: `"batch"`, `"flex"`, `"flex_discount"`, `"priority"`, `"priority_on_demand"` and `"standard"`. The value `"fast"` belongs to the `speeds[]` filter and the `speed` field, which take `"standard"` or `"fast"`. To see fast usage, send `speeds[]=fast`. Note that `"standard"` appears in both lists, so check which parameter you attach it to. This endpoint is part of the legacy Usage and Cost API, and new integrations should call `GET /v1/organizations/analytics/usage`.